A test in the prefix check section of the Claude Fable 5.2 and Claude Mythos 5.2 migration guide shows whether an application edits conversation history. It is intended for code that builds the `messages` array itself. The result matters because, on Claude Fable 5.2, a request gets a 400 error when anything before a thinking block (the `system` prompt, the `tools` or an earlier message) has changed since the model produced that block.